Making an editable talking-head video from inside a chat is the stated purpose of one connector in the Claude marketplace on claude.com. That connector is AI Producer by OpusClip, whose listing sums up its function as editing videos with AI and opens its description with the words "Create an editable talking-head video in chat."